Two former classmates compare notes. Dev is a senior associate at a large firm, and Joanne is IP counsel inside a manufacturer. Both want their legal tooling to know who must sign off before a letter goes out, but their setup questions differed.

Both ran the cold-start interview, the setup skill of the ip-legal plugin in Anthropic's claude-for-legal repository. In-house, midsize and large-firm users are all asked for their approval chain in Part 4, so the plugin can build a formal approver chain for each letter type. The details depend on the practice setting. As a midsize/large firm user, Dev is asked about his approval chain, partner sign-off thresholds, and who approves assertion letters. Joanne, as an in-house user, is asked about her approval matrix, who the GC (general counsel) is, and when something goes to the business or to outside counsel.